**Thinking support by model family**

Thinking, Claude's reasoning before an answer, is supported on these model IDs:

- Fable: `claude-fable-5-2`, `claude-fable-5-1`, `claude-fable-5`
- Mythos: `claude-mythos-5-2`, `claude-mythos-5-1`, `claude-mythos-5`, `claude-mythos-preview`
- Opus: `claude-opus-5-6`, `claude-opus-5-5`, `claude-opus-5`, `claude-opus-4-8`, `claude-opus-4-7`, `claude-opus-4-6`, `claude-opus-4-5-20251101`
- Sonnet: `claude-sonnet-5-6`, `claude-sonnet-5-5`, `claude-sonnet-5`, `claude-sonnet-4-6`
- Haiku: `claude-haiku-5-5`, `claude-haiku-4-5-20251001`

The list spans five families and twenty models on Claude Platform.